`voice-profile.md` ships in Anthropic's Small Business plugin without any owner's voice profile built. The only filled-in profile it contains is a worked example for a sample owner, Ray Okonkwo of Okonkwo Mechanical. At the end of the file, under the Profiles heading, a placeholder reads "No profile built yet. The first one gets written here."